**Q: My guess is that hookify patterns are ordinary Python regular expressions. True?**

True. Patterns in Anthropic's hookify plugin use Python regex syntax. Write `\s` for whitespace, `|` for OR as in `(foo|bar)`, and `.*` to match anything. Special characters need escaping, so a literal dot is `\.`.

The hookify README gives these example patterns:

- `rm\s+-rf` matches a command such as `rm -rf /tmp`.
- `console\.log\(` matches `console.log("test")`.
- `(eval|exec)\(` matches `eval(` or `exec(`, as in `eval("code")`.
- `chmod\s+777` matches `chmod 777 file.txt`.

In a simple rule, the expression goes in the `pattern` field of the frontmatter.